Code Mode is an experimental feature that Claude Desktop v19.9903.0 (2026-12-10) added to third-party (3P) installs that an organization manages. People turn it on themselves in `settings.json`. It is available only if `coworkEgressAllowedHosts` is `*` and the organization doesn't limit folders or built-in tools. An administrator who wants it to stay off adds `REPL` to `disabledBuiltinTools`.